To check that a new Claude job works in GitLab, either start it by hand under **CI/CD** → **Pipelines** or set it off from a merge request. With the merge request route, Claude proposes updates in a branch and opens a merge request when one is needed. Both tests assume that the job and the `ANTHROPIC_API_KEY` variable already exist, as in the quick setup of Claude Code for GitLab CI/CD, a beta integration.